Multiagent workflows are switched on at creation time in the example call to Create Agent, the Claude API's beta endpoint for Managed Agents. The setting has two levels, each with its own `type`: the inner `workflows` object uses `enabled`, and the outer object uses the identifier `multiagent_20261001`. Both sit under the top-level body field named `multiagent` in the `POST /v1/agents` payload.

```json
"multiagent": {"type": "multiagent_20261001", "workflows": {"type": "enabled"}}
```